An admin has turned on Claude Science (beta), but the five statisticians who need it still can't use it. They share a custom role with forty colleagues who shouldn't gain anything new.

With custom roles, members who use Claude Science also need **Chat**, **Code execution and file creation**, and **Chat and Cowork unified** in **Organization settings > Roles**. Editing a role changes it for everyone who has it, so editing the shared role would reach all forty-five people. Instead, he creates a new role with those three permissions and assigns it to a group containing only the statisticians. They keep their other permissions.

A new role starts with all the organization's models. If he limits models or effort by role, he must set the same limits on the new role's **Models** tab.